**Which Bundles escape the attachment lock in Claude Tag read-only mode?**

Two kinds: the on-call Bundle and a channel's own Bundle. People can attach, detach, and delete either one, wherever it's attached, while the mode is on. Since Bundles give Claude access, each of those actions can affect what Claude can use in a channel.

The on-call status itself is locked, though. Turning a Bundle into the on-call Bundle is refused, and so is turning the on-call Bundle back into a normal one. An organization owner gets the same refusal. Read-only mode covers manual changes in claude.ai and Slack and belongs to the Claude Tag API (beta, Claude Enterprise organizations only).